US Data Zone Standard is a deployment type for Claude in Microsoft Foundry that keeps inference within the United States. You create one by setting **Region scope** to **Data Zone** while configuring the deployment. That value is an option only if the deployment is hosted on Azure, so start from a model that offers Azure hosting. **Global** is the other value that **Region scope** accepts.